**Comparing the two parts of the Slideworks plugin**

The Slideworks plugin for Claude includes a connector and a skill. They have similar names but different jobs, and the table sets them side by side.

| | Connector | Skill |
|---|---|---|
| Name | Slideworks | `slideworks-deck` |
| Defining detail | Connects to `mcp.slideworks.io` | Described as the one to use whenever the user asks for a deck |
| Job | Picks curated layouts on the Slideworks master and renders them | Builds consulting-grade PowerPoint slides and decks with the connector |

The relationship runs in one direction in the skill's description: `slideworks-deck` relies on the connector. Choosing layouts and rendering them on the Slideworks master are attributed to the connector, and the overall task of producing slides and decks is attributed to the skill that uses it.

Only one of the two parts is listed with an address. The connector is the component that reaches `mcp.slideworks.io`. The skill, by contrast, is listed with a description of what it does and when it applies, and a request for a deck is a case that the description names.

Together the two components make up the plugin that appears in the Claude marketplace under the name Slideworks. According to that listing, the plugin's purpose is to produce PowerPoint decks of consulting grade, using the curated library that Slideworks provides.